With `allow_mcp_servers` at `false`, a `limited` cloud environment in Claude Managed Agents (beta) requires every MCP server host to appear in `allowed_hosts`. If the agent declares a server whose host is missing, creating the session returns a 400 error. The check extends to any agent that this agent can delegate to. Two fixes exist: set the flag to `true`, or list the host, as this Python SDK example does for a server at `mcp.example.com`:

```python
environment = client.beta.environments.create(
    name="mcp-listed",
    config={
        "type": "cloud",
        "networking": {
            "type": "limited",
            "allowed_hosts": ["mcp.example.com"],
        },
    },
)
```